**Tracking Claude Code spend by key through a proxy**

Sending every Claude Code request through a proxy lets an organization count spend for each key, which gives per-user cost attribution on Amazon Bedrock, Google Cloud's Agent Platform, or Microsoft Foundry. A proxy used this way is called an LLM gateway. Anyone choosing software for the job should know two things about the open-source tool that several large enterprises reported using: the project has no affiliation with Anthropic, and it hasn't been through a security audit. That tool is LiteLLM.